Converting a fitness coaching bot to a preview capability, a Rust developer renamed `MessageParam` to `BetaMessageParam` and then went hunting for the matching name of the request type. The file still imports `MessageCreateParams` from `anthropic::types::messages`.

That import is the line to change. Beta features of the Claude API's Messages endpoint are called in the Rust SDK (the `anthropic` crate, itself in beta) through `client.beta().messages()`, which takes the types in `anthropic::types::beta::messages`. Most of them carry a `Beta` prefix. `MessageCreateParams` is an exception: the name is unchanged, and only the module path differs.

```rust
use anthropic::types::beta::messages::{BetaFallbacksParam, BetaMessageParam, MessageCreateParams};

let params = MessageCreateParams::new(
    "claude-opus-5-6",
    [BetaMessageParam::user("Plan my rest day")],
    16000,
)
.add_beta("server-side-fallback-2026-07-01")
.fallbacks(BetaFallbacksParam::Default);
let message = client.beta().messages().create(params).await?;
```

Each beta feature also needs its header, which `add_beta()` supplies.